**Removing repeats from a search result without losing citations**

A developer trimming a search tool's output for the Claude API has three things to preserve: the passage text, shown a single time; the record of which queries returned it, kept as tags; and the label the model uses to cite it. One shortcut is off limits. Writing "already shown above" where a repeat used to be can lead the model to run another search or to lose facts it needed. Merging the per-sub-query lists in this manner is passage deduplication.